A bike-share operator is porting a support assistant to Rust. The assistant should let Claude look up how many bikes are docked at a station, and the engineer spends an afternoon searching the crate for a helper that runs the lookup function automatically and passes the result back.

That kind of helper is called a tool runner, and the Anthropic Rust SDK (the `anthropic` crate, in beta) doesn't include one. Tool use with the Claude API in Rust is written as a manual loop, meaning the application's own code drives each round. It sends the request with `client.messages().create(...)`, runs the station lookup when the reply contains a tool call, adds the reply and the result to the conversation, and sends again until Claude answers without asking for a tool. A reply that was cut off in the middle of a tool call should not be added to the conversation.